**Q: I already have a web app running at its own address. I figured MCP Apps launched with a content type where I just give the host that URL. Did it?**

Not in the MVP, the initial version that SEP-1865 (MCP Apps, created 2025-11-21, Final status) defined, which was HTML-only. The authors agreed that external URLs are among the easiest content types for a server to adopt, since a regular app can be embedded. They still deferred them, citing concerns about model visibility, the inability to screenshot the content, and the review process. The SEP adds that external URLs may effectively be supported through its `externalIframes` capability. It is a historical record, so confirm against the current specification.